Ruby developers describe the schema for Claude's structured outputs (responses that follow a JSON schema) by writing a class, one line per field. A mandatory field uses `required`, and a field that is not mandatory uses `optional`. In the Anthropic Ruby SDK, the class holding these declarations inherits from `Anthropic::BaseModel`. The model below has a required float and an optional string.

```ruby
class FamousNumber < Anthropic::BaseModel
  required :value, Float
  optional :reason, String, doc: "why is this number mathematically significant?"
end
```